**Get Bundle Repositories: four kinds of access it doesn't list**

The response of Get Bundle Repositories isn't a full record of what a Claude Tag Bundle can reach. It omits:

* Access to a personal account's repositories, which can be write access
* Access through a GitHub Enterprise host on a port other than 443, or one set up twice, which can also be write access
* Access to a disconnected GitHub organization, which can work and be listed again on reconnection
* Access to a repository that the GitHub App stopped reaching, which can work and be listed again if the repository comes back

The Claude Tag API is a beta for Claude Enterprise organizations only.